To test whether an agent can find the cause of a problem, an eval should preferably supply just the symptom a user would plausibly report and leave the agent to gather everything else. Once the prompt names the relevant file, quotes the log line or gives the failing test name, the task measures hint-reading instead of hint-finding. This guidance for diagnose-or-fix tasks comes from `references/audit.md`, the eval health checklist in the eval-audit-and-sweep skill of Anthropic's cwc-workshops repository, where it is labelled "Agentic tasks: symptom, not investigation."